An account director at an agency wants a regular, unattended check of his ad accounts that suggests improvements. He does not want anything in the live campaigns altered while nobody is watching.

The `/optimization-review` command in the Windsor.ai for Paid Media plugin for Claude fits that requirement.

```
/optimization-review
```

It is a read-only review of every connected ad account, and it ends in a numbered list of proposed changes. According to the plugin's listing, the command is "safe to run as a scheduled task because it never applies anything." He can therefore set it up as a scheduled task, read the numbered proposals afterward, and decide for himself which ones to act on.